`claude mcp add --web` in Claude Code, which adds a remote MCP server to a claude.ai account as a connector, has a specific rule on Team and Enterprise plans. People on those plans connect the servers that their organization has added. Owners can add other servers. The claude.com changelog set out this rule on Dec 3, 2026, in the entry "Add connectors from your terminal."